Putting a freshly stored connect token to work on a Docker Compose install of a Claude Enterprise MCP tunnel means recreating one service and verifying its log. A good log contains `relay authenticated`. It also contains no line with `at capacity`, and both conditions must hold. You view it with `docker compose logs tunnel-client`. The recreation comes first, run in the install's deployment directory:

```bash
docker compose up -d --force-recreate --no-deps tunnel-client
```